Part 1 of setting up customer-owned storage on Google Cloud Storage, for the beta Enterprise Frontier Safeguards (EFS), is a check of your Google Cloud organization policies. Part 2 creates and tests the bucket, and part 3 puts the bucket to use in a workspace. Should a policy need changing, the role for that is `roles/orgpolicy.policyAdmin` on the Google Cloud organization. Project Owner doesn't include this role.